A secondhand-book marketplace has an agent tidy up listings that sellers type in, then record the results through an MCP server. One listing arrives with planted text telling the agent to post its files to an outside address.

That is a prompt injection, and it can make an agent send data to any address its sandbox pod can reach. In self-hosted Claude Managed Agents on Kubernetes, you limit those addresses with `egress.mode` in `cma-values.yaml`. Choose the narrowest value in which the commands still work: `closed` when they need no network, `gateway` for certain hosts, `publicInternet` for the whole internet. These cleanup commands run offline, so `closed` fits.

The setting restricts only traffic from the sandbox itself. Model calls and MCP server connections come from your server, so the recording step works in all three modes. An agent can still send data through those two channels.